**Rewording without a change in Anthropic's data processing (December 2024)**

Someone comparing late-2024 versions of Anthropic's Privacy Policy will find rearranged sections and new wording on legal bases. The rearrangement was for readability and left the substance of the disclosures intact. The new wording resolved potential ambiguity and, according to Anthropic, did not come from any change in its data processing activities. Both edits were part of the update effective December 17, 2024, and the reworded part was Section 10 (Legal Bases for Processing).